**Odd one: adaptive thinking is on, I forced a tool call, the request succeeded, and `content` has no thinking block at all. Did the Claude API drop it?**

Nothing was dropped. When a model accepts forced tool use under adaptive thinking (`thinking: {"type": "adaptive"}`), the forced call skips thinking. The response begins directly with the tool call and contains no `thinking` block.

Adaptive thinking is the mode in which Claude decides when and how much to think. It accepts forced tool use in general, but certain models are exceptions, and Anthropic's "Forcing tool use" documentation names them, so check that list before you switch models. In your parser, select blocks by `type` instead of by position, because a `thinking` block isn't guaranteed to come first or to appear at all.